Guessing how a Claude model switches off its up-front reasoning is risky, since the accepted setting differs: Claude Haiku 5.5 takes `"disabled"`, Claude Sonnet 5.5 takes `"between_tools"`, and many models allow neither. A wrong guess in `thinking.type` costs a 400 error from the Messages API. The lookup that removes the guesswork is in the Models API, where the model's `capabilities.thinking.types` lists each value with `supported` set to true or false. Check it first, then send only a value that is supported.